A user who says "this process is slow", asks "how can we improve", wants to "streamline this workflow", complains of "too many steps" or mentions a "bottleneck" is using one of the trigger phrases for `process-optimization`, a skill in Anthropic's Operations plugin. Exact wording is not the only route in. Describing an inefficient process that the user wants to fix is also a stated trigger for this skill, which analyzes and improves business processes.